**`approle.role_id` and `approle.secret_id_file`**

`approle` is a HashiCorp Vault login method for the `secret_store` of a self-hosted Claude Managed Agents server, and it has two settings. `role_id` holds the role ID directly. `secret_id_file` is the path of a file from which the server reads the secret ID. Use this method with Docker Compose, on a host, or with the server Helm chart.

```yaml
secret_store:
  type: hashicorp_vault
  address: https://vault.internal:8200
  prefix: cma-server/prod/
  approle:
    role_id: <role-id>
    secret_id_file: /run/vault/secret-id
```